A spreadsheet-analysis tool runs long sessions on Claude Opus 5.6. In one session a request was refused and Claude Opus 5.5 answered it, so the history now holds `thinking` blocks, which carry a model's reasoning, from two models. The developer later moves the session back to Claude Opus 5.6 and asks whether the reasoning from the detour is lost.

With one exception, it is not. When a conversation returns to the model first requested, here Claude Opus 5.6, that model reads both its own thinking and the fallback model's. The exception covers model pairs that work only on certain cloud platforms, which the Preserved thinking documentation lists, so the developer should check the pair and platform there.

The other direction differs: Claude Opus 5.5, like every permitted fallback model, cannot read the thinking of the model that declined. Claude Platform's general guidance also remains to stay on the model that answered.